**Can Claude's sandbox edit files directly and write, say, non-Python code, or do I have to wrap everything in a Python script?**

The Python wrapper was needed only with the first version of the code execution tool, which was Python-only. On September 2, 2025, Anthropic launched v2 of the code execution tool in beta as a replacement for that original. Version 2 brought Bash command execution and direct file manipulation, and those capabilities included writing code in languages other than Python. With v2, Claude could run a shell command or change a file without routing the step through Python first.